Recovering the cost of acquiring a customer in under 12 months earns a best-in-class rating, under 18 months is good, and taking more than 24 months is concerning. A related test compares a customer's lifetime value (LTV) with customer acquisition cost (CAC): a ratio below 2x is concerning, one above 3x is good and one above 5x is best-in-class. These are the CAC payback and LTV:CAC benchmarks that the `unit-economics` skill in Anthropic's private-equity plugin (anthropics/financial-services) applies to private equity targets.